Revenue & Sales, a section of the business-pulse skill's report in Anthropic's Small Business plugin, uses whichever payment connectors are available among PayPal, Square and Stripe. For PayPal, Claude sums completed settlements over a 7-day window and computes the delta against the prior 7 days. Square, if connected, gets the same sum and trend. When both PayPal and Square are connected, figures are reported combined and per source. Failed or pending PayPal transactions over 200, in the business's currency, are flagged.